Claude Duet, Anthropic's proactive agent that works across a user's connected apps, offers two ways to handle a website's password prompt. The user can let 1Password handle the login, or type the password into a sign-in form inside the Claude app. On the 1Password route, Claude Duet asks for a credential, the user approves that request in 1Password, and the credential then goes to the browser without passing through the model.